**I came across `BetaOrganizationInviteActor` in Anthropic's beta organization API and figured it must always represent a human user. True?**

That's mistaken, because `BetaOrganizationInviteActor` is a union type, meaning a value can be any one of several types. It has five members in total. Three of them are `BetaOrganizationInviteUserActor`, `BetaOrganizationInviteServiceAccountActor` and `BetaOrganizationInviteAdminAPIKeyActor`, and there are two more. The reference for Invites writes the definition this way:

```
BetaOrganizationInviteActor = BetaOrganizationInviteUserActor or BetaOrganizationInviteServiceAccountActor or BetaOrganizationInviteAdminAPIKeyActor or 2 more
```

The user variant is therefore only one of five, and code that handles this type should not assume it is the one it received.